A general counsel at a small software company worries that an assistant might write something stiff and then fire it off unseen. She asks what happens once all the facts are entered. Step 5 (Generate Response) of the `/legal-response` skill in Anthropic's Legal Productivity Plugin answers this: Claude is told to populate the template with the gathered details and present the draft to the user for review before sending.

The step also sets standards for the draft. Its tone should be professional, clear and not overly legalistic for business audiences. It should include all required legal elements for the response type, reference specific dates, deadlines and obligations, give the recipient clear next steps, and carry appropriate disclaimers or caveats. The skill assists with legal workflows without providing legal advice, and qualified legal professionals should review responses, especially regulated communications.